A Go project that wants schema-following JSON from Claude while staying off beta methods should supply a raw JSON schema, which works with the stable `client.Messages.New` in the Claude Go SDK. The other way of using structured outputs is to let the SDK generate the schema from a struct. That option is a beta capability in Go: the struct pointer is set as `anthropic.BetaJSONOutputFormatParam{Schema: &contact}`, where `contact` is a struct variable, and the request is sent through `client.Beta.Messages.New`.